An `org:admin` OAuth token is a bearer credential for Anthropic's Admin API. It covers nearly all Admin API endpoints of a Claude Console organization, including those that accept only OAuth. The default SDK client and the `ant` CLI read it automatically from `ANTHROPIC_AUTH_TOKEN` and send it in the `authorization: Bearer` header. One thing outside its reach is the Compliance API's Activity Feed, which takes an Admin API key.